Amara is packaging a weather-data tool for Claude Desktop, and users must enter their own API key. She is about to write custom code to encrypt that key on three operating systems.

Desktop extensions, the packaged local MCP (Model Context Protocol) servers for Claude Desktop, already handle this. In her `manifest.json`, she marks the configuration field for the key like this:

```
"sensitive": true
```

Claude Desktop then encrypts the value automatically, using the secure storage of the operating system. That storage is Keychain on macOS, Credential Manager on Windows, and the distro's keychain manager on Linux. She applies the same marking to any other configuration field that holds a sensitive value.